Four helper agents hunt for the cause of a failing build in Kwame's Python tooling. One finds it early, and the other three carry on with work that nobody needs.

In the Claude Cookbook's async subagents pattern (recipe "Async multi-agent orchestration", Anthropic Python SDK plus asyncio), the lead agent dismisses them with the custom `kill_subagents` tool. It cancels running helpers and takes a required `subagent_ids` array of strings with `minItems` 1. In the handler, `helpers` maps names to asyncio tasks and `hub.status` tracks each agent's state:

```python
async def _kill(block):
    killed_ids, to_await = [], []
    for sid in block.input["subagent_ids"]:
        if sid in helpers and not helpers[sid].done():
            helpers[sid].cancel()
            hub.status[sid] = "done"
            to_await.append(helpers.pop(sid))
            killed_ids.append(sid)
    await asyncio.gather(*to_await, return_exceptions=True)
    return f"cancelled: {', '.join(killed_ids)}" if killed_ids else "no matching active helpers"
```

Only helpers whose task exists and is not yet done are cancelled. Their status becomes "done", and they are awaited with `return_exceptions=True`. If no ID matches, the lead reads "no matching active helpers".